A C# developer adding Claude Managed Agents (beta) to a project gets Anthropic's SDK for that language from NuGet, where it comes as a package. To find the relevant types, the developer looks for a shared prefix in their names. In the Anthropic C# SDK that prefix is `BetaManagedAgents`, and the family is written as `BetaManagedAgents*`.